# Pairing notes: from a chat message to a graded PR in Claude Managed Agents

Mira and Tomas are planning a TypeScript service in which an agent produces one pull request for a repository.

**Mira:** How does the agent get the code?

**Tomas:** Through the `resources` array of `client.beta.sessions.create`, which is in the SDK's beta namespace. We add a `github_repository` entry. The `mount_path` says where the repository lands, `checkout` picks the branch, and the token comes from an environment variable.

```typescript
// agent and environment already exist
const session = await client.beta.sessions.create({
  agent: { type: "agent", id: agent.id, version: agent.version },
  environment_id: environment.id,
  async_tools: { type: "enabled" },
  title: "Pull request session",
  resources: [
    {
      type: "github_repository",
      url: "https://github.com/owner/repo",
      mount_path: "/workspace/repo",
      authorization_token: process.env.GITHUB_TOKEN,
      checkout: { type: "branch", name: "main" },
    },
  ],
});
```

**Mira:** And `title` is simply the session's name. I planned to start the work with a `user.message` event.

**Tomas:** A PR is one deliverable that we can check, so the default kickoff is `user.define_outcome`. We write a rubric, meaning the criteria for acceptable work. The harness grades each iteration against it, and the agent keeps revising until it passes.

**Mira:** Could I send the outcome and add a message alongside it to get things moving?

**Tomas:** No. The kickoff is either a `user.message` or a `user.define_outcome`, never the pair.

**Mira:** My draft config asks for 30 iterations.

**Tomas:** That is over the limit. The `max_iterations` field on the outcome event goes up to 20. It is optional, and leaving it out gives us 3.

**Mira:** Then I will set it to 5 and write the rubric next.